Tomasz, a backend developer at a video game studio, is writing a tool to edit one of his organization's Claude API keys. His first draft puts the key's identifier inside the JSON body, and he is unsure whether that is how the API learns which key to change.

The identifier belongs in the URL. Update API Key, a beta endpoint of the Claude API, selects its target through the path parameter `api_key_id`, a string holding the ID of the API key:

```
POST /v1/organizations/api_keys/{api_key_id}
```

An ID looks like `apikey_01BcDeFgHjKmNpQrStUvWxYz`, so a request for that key goes to `https://api.anthropic.com/v1/organizations/api_keys/apikey_01BcDeFgHjKmNpQrStUvWxYz`. The body carries only the optional `name` and `status` parameters. Tomasz moves the ID into the path and leaves the body for the values he wants changed.